Priya, a paralegal in a county attorney's office, signed in to Claude Desktop without any error, but the list where she expected to choose a model showed nothing at all. She considered signing out and back in.

The list she was looking at is the model picker. In Claude Desktop connected to Claude for Government, the model picker lists the models that the user's organization gives them, so what it contains comes from the organization. When someone can sign in but finds the picker empty, the step to take is to ask the organization's owner to check their access. Priya sends the owner a note saying that her sign-in works and her model picker is empty, and asks for her access to be checked.